# Checklist before your first customer-billed Claude API request

Use this list when adding linked billing to an app that calls a supported model such as `claude-opus-5`. Linked billing charges requests to a customer's Claude organization. It belongs to Claude Platform OAuth, a Beta Service that can change and might not be suitable for production use.

- [ ] **Anthropic bills your organization directly.** If it doesn't, Anthropic can't bill customers on your behalf, and the requests fail with a `403 permission_error` that has no error code. Bill customers from an organization that pays Anthropic directly.

- [ ] **Every request that sends `billing_policy` includes the `user-profiles-billing-2026-10-01` beta header.** Without it, expect a `400 invalid_request_error` with no error code.

- [ ] **`billing_policy` is complete and valid.** A missing or invalid field produces that same 400, so check the object as well as the beta header when you see it.

- [ ] **`bill_to: "user_profile"` travels with the `anthropic-user-profile-id` header.** The header holds the customer's user profile ID, and leaving it out returns a 400 `user_profile_required`. Requests made with a customer's access token can skip the header.

- [ ] **Billable code execution features are kept off customer-billed requests.** The combination returns a `400 invalid_request_error` with no code. Route these requests through your operator service account (the service account that operates your OAuth app), billed to you.

- [ ] **Message Batches hold only requests billed to you.** A batched request that bills a customer ends as an `errored` result with `invalid_request_error`.

The last two items depend on your organization being able to pay for requests. If Anthropic has limited your organization to billing customers, sending a request billed to you doesn't work.